Several people share one instrument in a core facility, and the facility manager wants each converted run to show who did the work and to keep readings apart from later results. She asks where, inside a single run's record, those pieces go.

According to the Field Classification Guide in the instrument-data-to-allotrope skill of Anthropic's bio-research plugin, the Allotrope Simple Model (ASM) stores per-run or per-sequence data in entries of the `<technique>-document[]` array. Each `<technique>-document` holds four things. The `analyst` field records who performed the analysis. The `measurement-aggregate-document` groups the individual measurements. The `processed-data-aggregate-document` holds results from data processing algorithms, and the `calculated-data-aggregate-document` holds values computed from raw measurements.

So the person's name goes in `analyst` at the level of the run's technique document, next to the three aggregate documents rather than inside any one of them.